# Troubleshooting: Claude Answers in the Wrong Language or Reads Awkwardly

**Symptom: replies follow the user's language rather than the product's.**
Without an instruction, Claude infers the response language from the conversation. For production use, declare the target language. The system prompt is the most dependable place, since the instruction then holds steady on every turn. With the Python SDK and Claude Opus 5.6:

```python
client = anthropic.Anthropic()

message = client.messages.create(
    model="claude-opus-5-6",
    max_tokens=1024,
    system="Always respond in French, regardless of the language the user writes in.",
    messages=[{"role": "user", "content": "How do I reset my password?"}],
)

print(message.content)
```

**Symptom: the language chosen in the app's settings is ignored.**
Check whether the selection ever reaches the request. An application that lets people choose a language at runtime should interpolate the choice into the `system` text. Leaving Claude to infer it from the user's message is the approach to avoid.

**Symptom: a translation feature produces the wrong target language.**
Name the language being translated from and the language being translated into. A prompt such as `Translate the user's message from German to Korean. Respond with only the translation.` does both.

**Symptom: results are weaker than expected for Hindi, Arabic or Japanese input.**
Look at how the text is submitted. If the pipeline transliterates it, meaning that it converts the text into a different script such as Latin letters, send the native script instead. Claude gives optimal results when text arrives in its own script. Claude handles most world languages written in standard Unicode characters.